If the Claude Console sidebar reads **Account managed by AWS**, the AWS KMS setup page written for Claude Platform and Claude Enterprise is not the one to follow when supplying the organization's own encryption key. The key still lives in AWS KMS, but a dedicated setup page applies, and the person doing the work needs the Admin role. That sidebar text identifies Claude Platform on AWS, and the feature is customer-managed encryption keys (CMEK), which Anthropic uses to encrypt certain data at rest.